A lab head has three trainees in trouble in the same week. One has an instrument problem halfway through, one cannot reach the aim she proposed, and one has results nobody can interpret. He suspects they need different advice.

Phase 2 of the workflow in the Problem Inversion Strategies reference, from the scientific-problem-selection skill of Anthropic's Bio-Research plugin, matches each obstacle to a recommended strategy. A technical barrier mid-project calls for Strategy 1, unfixing parameters, which lets a fixed choice float. Being unable to achieve the original goal calls for Strategy 2, pursuing a comparable goal. Having data with unclear meaning calls for Strategy 3, answer seeking question, which asks what question the data does answer. The first trainee therefore gets Strategy 1, the second Strategy 2 and the third Strategy 3.